**Worked example: four failures while bringing up a federated workload**

A team deploys a container that calls the Claude API through the Anthropic SDK with Workload Identity Federation (WIF). The SDK reads an identity provider's JWT from the path in `ANTHROPIC_IDENTITY_TOKEN_FILE` and exchanges it at `POST /v1/oauth/token` under a federation rule.

The first request ends in a file-not-found error. The path was never opened earlier, since the SDK reads the file lazily when it performs the exchange. The projected-token volume turns out to be unmounted, so the team mounts it and checks that the path matches.

Next comes `401 authentication_error`. Decoding the JWT shows an `exp` ten minutes old, far outside the 30-second skew window. The team confirms that the identity provider projects a fresh token into the file and that the SDK rereads it.

A second 401 follows, and the Claude Console authentication history gives the reason `workspace_id_required`. The rule is enabled for all workspaces, and the same requirement applies to any rule enabled for more than one. The fix depends on the client:

- With the SDK, set `ANTHROPIC_WORKSPACE_ID` to the desired `wrkspc_...` ID.
- On a raw request, send that ID in the `workspace_id` body field.
- With the `ant` CLI, put `workspace_id` in a federation profile and set `ANTHROPIC_PROFILE` to the profile's name.

```bash
export ANTHROPIC_WORKSPACE_ID="wrkspc_..."
```

Now the exchange succeeds, yet one Claude API request returns 403. A 403 after a successful exchange means that the token's scope does not cover the endpoint, so the team examines the rule's `oauth_scope`.